A client secret that can't be viewed after submitting a Claude connector listing is expected behavior. The secret is saved on submission and never shown again, and a developer who reloads the page before submitting must retype it. The OAuth client takes effect for new connections once the listing is published, though not in every case. An Enterprise Managed Auth sign-in skips it, as does a connection where an admin in the user's organization already entered a client for the MCP server's URL. These rules belong to the developer portal's handling of Anthropic-held client credentials, the `oauth_anthropic_creds` type.